**Migrating an agent that consults an advisor but delegates nothing**

Some Claude Managed Agents (beta) agents used the older `coordinator` type with a single entry: an advisor, a model consulted mid-turn. Such an agent carries out its tasks itself and has no team to hand pieces to. Its move to `multiagent_20261001` differs from the usual migration, which copies a roster and enables dynamic workflows. Here the advisor goes into the `advisor` member, and the update switches off the other two with `subagents: {"type": "disabled"}` and `workflows: {"type": "disabled"}`.